**Q: One of our users suddenly lost all Zoom access, every token dead, and we never revoked anything on our side. What could have happened?**

The user re-authorized your app or removed it. Those are the causes that the OAuth token lifecycle guide in the partner-built Zoom plugin (Anthropic's knowledge-work-plugins repository) gives when all tokens are revoked unexpectedly. Re-authorizing invalidates all of that user's previous tokens and issues new ones, while removing the app invalidates all of the user's tokens until access is granted again. For a solution, the guide says the app should detect two errors, 401 (Unauthorized) and 4741 ("Token has been revoked"), and then prompt the user to re-authorize.